"Claude for Investing Teams" is an on-demand webinar from Anthropic for investment professionals at private-markets firms. Its premise is that investing runs on documents: confidential information memorandums (CIMs), data rooms, filings, models, memos and letters to limited partners (LP letters). The session shows how Claude handles that document work in practice, across the workflows that deal teams run every day.